`BetaWorkspaceRole` is the type of the `workspace_role` field in the Claude API's `BetaWorkspaceMember` object, which the beta Create Workspace Member endpoint returns. The field reports the role of the Workspace Member and has five possible values:

- `"workspace_admin"`
- `"workspace_billing"`
- `"workspace_developer"`
- `"workspace_restricted_developer"`
- `"workspace_user"`

`workspace_billing` is part of this response type, although a Create Workspace Member request cannot assign it.